**Q: No lawyer on call. Where does the litigation-legal plugin suggest I find one?**

For non-lawyers without regular attorney access, the cold-start-interview skill of the litigation-legal plugin (anthropics/claude-for-legal) points to your professional regulator's referral service. It calls this the fastest starting point for finding a licensed attorney, solicitor, barrister or other authorised legal professional. The bodies it names are the state bar in the US, the SRA or Bar Standards Board in England & Wales, and the Law Society in Scotland, Northern Ireland, Ireland, Canada or Australia. Elsewhere, use your jurisdiction's equivalent. The skill notes that many offer free or low-cost initial consultations.